`/ralph-loop` is the slash command of the Ralph Loop plugin, which Anthropic publishes in its anthropics/claude-plugins-official repository on GitHub. Running it starts a Ralph Loop, an iterative cycle in which an agent is repeatedly given one prompt, inside the Claude Code session that is already open. Its definition lives in `plugins/ralph-loop/commands/ralph-loop.md`, where the frontmatter describes it this way:

```yaml
description: "Start Ralph Loop in current session"
```